**Legacy thinking settings on current Claude models: two failure modes**

Legacy thinking settings, meaning thinking configurations carried over from older Claude requests, break in two different ways. A dated budget-tokens shape, planted in a measured migration, was rejected at the field level on every current model, as probes verified, and no comparison could run until it was re-authored. The period-correct form behaves differently: it runs everywhere and inflates cost without crashing. The second mode is worse, since nothing forces anyone to notice it.